Once a Claude Code slash command has been tested, four jobs remain. The prompt is made clearer, edge cases are dealt with, examples go into comments, and the command's requirements are written down. The README for the plugin-dev command-development skill in anthropics/claude-plugins-official groups this closing work under the step named Refine, number five in its development workflow.